Pricing, mix, costs and leverage are the four drivers named for explaining why a company's profitability changed in a quarter. They support two paired questions, one on gross margin and one on operating margin, each covering the direction of the move and the reason behind it. A forward view of margins completes the analysis. Anthropic's financial-services repository sets this out as Step 7, Margin Analysis, of the earnings-analysis skill in its earnings-reviewer plugin.